A "play", in the Common Room roi-attribution skill, is a segment. Claude looks one up by calling `list_objects` with objectType `Segment` and applying a `stringFilter` on `segmentName` with `like`. The skill warns that near-duplicate segment names are common. Claude is therefore told either to ask the user which segment is meant or to state which one it used.